**Per-message effort is a beta feature**

Per-message effort is how the effort level of Claude Sonnet 5.6 gets changed in the middle of a conversation. Effort is the setting that you test at several levels to weigh quality against cost, with `medium` as the default on this model. Per-message effort is in beta and is offered on supported platforms, so confirm that your platform is one of them before you design around it.